Some teams use Claude Console without any parent organization, which makes theirs a standalone organization. If such a team wants the Compliance API switched on, its organization first has to be eligible. Given eligibility, the role that can enable the Compliance API for that standalone Claude Console organization is the organization admin.